**After `client.files.upload`, what goes in the message?**

*I'm used to passing raw image data. With the Anthropic Python SDK's Files API, do I pass the upload object, the filename, or something else to `messages.create`?*

Pass the upload's `id`. Open the file in `"rb"` mode, upload it as a tuple of filename, file object and media type, then use `file_upload.id` as the `file_id` in a source of type `file`:

```python
import anthropic

client = anthropic.Anthropic()

with open("vision-example.jpg", "rb") as f:
    file_upload = client.files.upload(file=("vision-example.jpg", f, "image/jpeg"))

image_block = {"type": "image", "source": {"type": "file", "file_id": file_upload.id}}

message = client.messages.create(
    model="claude-opus-5-6",
    max_tokens=1024,
    messages=[{
        "role": "user",
        "content": [image_block, {"type": "text", "text": "Describe this image."}],
    }],
)
print(message.content)
```

Later messages can reuse the same ID. This source type is unavailable on Amazon Bedrock and Claude Models on Google Cloud (Google managed), which accept only base64 images.